When a hard problem sends Claude into long reasoning, a Claude Messages API request can run out of room before the answer has started. There are two direct fixes: allow more tokens, or lower effort. A beta feature, Resumable Messages, also lets Claude continue that reasoning in another request. The limit being exhausted is `max_tokens`, written `maxTokens` in PHP, `.maxTokens()` in Java, and `MaxTokens` in C# and Go.